**Q: My connection dropped halfway through a big FASTQ download with the bio-research plugin's GEO script. I think I can just run the same command again and keep what already arrived. Correct?**

A: Correct. The `sra_geo_fetch.py download` command in the nextflow-development skill of Anthropic's bio-research plugin automatically skips files that already exist. Re-running the same command is how an interrupted download is resumed. Suppose the interrupted command was this one:

```bash
python scripts/sra_geo_fetch.py download GSE110004 -o ./fastq \
    --subset "RNA-Seq:PAIRED" --parallel 6
```

Enter it again unchanged. Files that already exist are passed over, and the script downloads the rest of the paired-end RNA-Seq group of GEO study GSE110004.